**Q: I'm new to this. Why would signing in to Claude Code need a local port? A teammate and I got two differently worded sign-in messages, one about the browser and one about a "listener". Are these separate problems?**

They share one cause. When you sign in through `/login`, `claude auth login`, or `claude setup-token`, Claude Code opens a port on `127.0.0.1`, and your browser returns the sign-in result to that port. Both messages mean the port couldn't be opened:

- `The browser can't return the sign-in to Claude Code automatically`
- `Couldn't start the local listener that receives the browser sign-in`

The outcome is what differs. With the first, sign-in continues without the port, and you paste in a code from a URL that Claude Code shows. With the second, the sign-in stopped.